A QA lead signs off on a notification pipeline because its end-to-end test passes, but the test works by posting a sample payload straight to the receiving service, since firing a real deploy is inconvenient. Anthropic's On-Call Kit, in its deploy-rollout triage reference, explains why that sign-off proves less than it seems. A payload injected downstream of the sender never exercises the sender. In the reference's fictional incident, three separate "verified ✅" claims traced back to tests that bypassed the one broken component. The rule it draws is: "An e2e test must enter the pipeline at the same door production traffic does." When the real sender cannot be triggered, the reference says to record that as a known coverage gap and not as a green checkmark. The QA lead should either trigger the true entry point or note the gap.